**Does a delayed result disturb earlier reasoning?**

An engineering team builds a chemistry-simulation helper on the Claude Messages API. Claude thinks through a plan, launches a simulation that takes a while, and keeps talking with the researcher. The app sends earlier thinking blocks back on each request, and the team fears that delivering simulation output later will count as tampering with the history.

Preserved thinking is supported with async tools. It applies a prefix check to the conversation's earlier content. A running result (sent while the call is still in progress) and a late result (delivered afterward) are both new content appended to the end of the conversation, so both pass that check.

Certain edits to earlier content can fail it, for example adding the wait tool entry midway. What happens after a failure depends on the model, so the team should check the outcome for the model it uses.